**Q: Claude refused partway through, after some output and a few server tool calls. For the retry on another model, should I start over or pick up where it stopped?**

Continue when you can, because it lowers spend. With fallback credit, the Claude Platform beta enabled by `fallback-credit-2026-07-01`, continuing means sending the partial response back on the retry. The fallback model, the one you retry on, then writes only the rest of the answer, and server tools that already finished aren't billed again. The partial response still has a cost, as it is billed as normal input. The credit also doesn't refund the server tools that ran before the refusal.